Devon, a 3L, wants his exam preparation tuned to the habits of the person who teaches his Evidence class. He finishes listing his courses during setup of the claude-for-legal law-student plugin and notices that Claude never asked who teaches them.

That omission is deliberate. The `/law-student:cold-start-interview` skill, which runs the plugin's setup interview, instructs Claude: "Don't ask for the professor's name." In the skill's view, typing a name at setup is friction that adds no calibration signal.

The name can still reach the plugin through documents. If it appears on a past exam or syllabus that Devon uploads, the plugin will use it, and names on past exams help it match patterns. What Devon should do is share his professor's old exams when the materials part of the interview asks him to paste or link what he has.